An agent in the Claude Managed Agents beta may be configured with high effort, yet a session that swaps in its own model setting won't inherit that level. If the session supplies only `"claude-opus-5-6"`, the agent's `effort` is left behind. Supplying `{"id": "claude-opus-5-6", "effort": "high"}` sets the level for the session. The cause is full replacement: a session's `model` override takes the place of the agent's entire `model` object.